**Zero Trust compared with the perimeter-based security it replaces**

Anthropic's guide on Zero Trust for AI agents presents Zero Trust as a replacement for perimeter-based security. In the guide's telling, high-profile breaches exposed the limits of the perimeter model and pushed the industry to rethink its foundational assumptions, and the Zero Trust idea gained real momentum as a result. Two of the framework's three principles show what changed.

**Where a request comes from.** Under the principle "never trust and always verify," origin earns no exemption. All access requests go through authentication and authorization. Being inside the corporate network brings no lighter treatment, because an internal request gets the same scrutiny as a request from an external IP address.

**What the design aims at.** The principle "assume breach" moves attention away from preventing intrusion and toward limiting the damage an attacker can cause. Designers work on the expectation that compromise will occur. The guide lists three measures that follow from it:

1. Segment by identity.
2. Implement fine-grained access controls.
3. Ensure that compromising one system doesn't grant access to others.

| Question | Zero Trust's answer |
|---|---|
| Is an internal request checked less than an external one? | No, both receive the same scrutiny. |
| Is compromise expected? | Yes, systems are designed expecting it. |
| What is the design focus? | Limiting the damage an attacker can cause. |

The remaining principle, least privilege, grants only the minimum access necessary for a specific task.